How does a back end that relays Claude requests know that a caller is allowed? In the beta Claude for Foundation Models Swift package, the app can supply values that are sent on each request for the relay to check, as in `.proxied(headers: ["X-App-Token": "..."])`. A relay that needs no such values gets an empty dictionary. Either way, its location is given to `ClaudeLanguageModel` through `baseURL`, apart from the `headers` argument:

```swift
ClaudeLanguageModel(
  name: .sonnet5,
  auth: .proxied(headers: [:]),
  baseURL: URL(string: "https://api.example.com/claude")!
)
```